Anthropic's published egress range is what an administrator adds to the IP allowlist of any service that is connected to Claude Tag and restricts access by source IP. Claude Tag is Claude working in a team's Slack channels. Every service connected to it must be reachable from the internet. The allowlist entry should be filed early, because enterprise allowlist changes can take days.